**Adding an enabled Claude model to Claude Desktop**

Enabling a Claude model on its card in Model Garden, in the Google Cloud console, readies the project, but a manual Claude Desktop setup on the Google managed service has its own model step. After choosing Vertex AI as the provider and filling in credentials, take the publisher model ID of a model enabled in that project. Enter it under Models, where the setup calls for one or more Model list entries.